**`rainbow_<color>` tokens in Claude Code themes**

`rainbow_<color>` and `rainbow_<color>_shimmer` are the Claude Code theme tokens for the seven-color gradient applied to the word `ultrathink` in the prompt input. Claude Code renders that gradient when `ultrathink` can raise a turn's effort. `<color>` is `red`, `orange`, `yellow`, `green`, `blue`, `indigo` or `violet`. A custom theme in `~/.claude/themes/` sets them under `overrides`:

```json
{
  "base": "dark",
  "overrides": {
    "rainbow_indigo": "#6366f1",
    "rainbow_indigo_shimmer": "#a5b4fc"
  }
}
```